**When the API behind an MCP tool doesn't respond**

If a booking API sends nothing back, a tool's `if` statements have no response to examine. The library making the call raises an exception of its own, and Claude gets an unexplained `Error executing tool find_available_rooms`. A tool built with version 2 of the MCP (Model Context Protocol) Python SDK should catch that exception, meaning intercept it in the tool's own code:

```python
try:
    rooms = await api.get("/rooms")
except httpx2.RequestError:
    raise ToolError(
        "The booking API isn't responding. "
        "Tell the staff member to try again later."
    )
```

Here the `httpx2` library supplies `api`, the connection to the booking API. The explanation reaches Claude because the handler raises a `ToolError`.